`/vercel-setup` is the setup command of the Vercel plugin for Claude Code. When run, it initializes the Vercel CLI, which is Vercel's command-line interface, and links your project. It is listed on the plugin's claude.com marketplace page together with `/deploy`, which pushes to production, and `/vercel-logs`, which fetches and analyzes deployment logs.

```
/vercel-setup
```